# Design note: routing Claude Messages API errors that stem from organization or workspace setup

Our service calls the Claude Messages API (`POST /v1/messages`). Five values of `error.details.error_code` come from how the organization or workspace is configured, so our alerts should say where to look.

**Settings controlled by an organization admin (HTTP 403).** When `permission_not_held` comes back, the user or service account that the request acts for is missing a permission the request needs. An organization admin can fix this by assigning a role that includes the permission, so the alert goes to the admin. When `organization_media_urls_disabled` comes back, an admin has switched off URL sources in the Console, and the request may not supply an image or a document by URL. The alert should state that this is an admin setting.

**Encryption keys (HTTP 503 and 409).** `cmek_key_unreachable` (503) reports that the workspace's customer-managed encryption key could not be reached. The service retries automatically. If the error persists, the on-call engineer checks that the key is available in the key management service or contacts Anthropic support. `skill_read_blocked_undecryptable` (409) is narrower: the request names a custom skill, and that skill is stored under an encryption key state that the workspace cannot decrypt at present. We log the skills named in the request with the alert.

**Storage (HTTP 503).** For `storage_not_ready`, the workspace's storage is not ready yet. The service waits a minute and tries again. A timer escalates after 10 minutes of failures: the engineer first checks the status under Storage destinations in the Claude Console and then contacts our Anthropic account team.